A journal referee, looking over a colleague's automated proof attempt, wants to know whether a claim once accepted could later be quietly edited away. The math-proof plugin's siege skill keeps a record designed against that. Alongside its running summary, a run holds a numbered ledger of claims, each marked PROVED, REFUTED or OPEN.

The summary is rewritten each round, but the ledger never is. The lines that the judge (the sub-agent planning the round) writes are appended verbatim, and the numbering is added for it. An existing entry is removed from force only by appending an explicit RETRACT line naming its number, in this form:

```
RETRACT 4: one-sentence reason entry 4 no longer stands
```

The referee can therefore still read entry 4 in `ledger.md`, along with the later line that withdrew it.